**`low`, `xhigh`, and `max`: side effects on Claude Fable 5.1**

`low`, `xhigh`, and `max` are effort levels on Claude Fable 5.1, and each end of the range has a side effect. Under `low`, the model calls search and retrieval tools less often and may answer from memory instead. Under `xhigh` or `max`, it can think for longer before it begins writing a long deliverable, so the request can take a long time or hit `max_tokens`. Long outputs at those two levels need room left for them.